**Routing exit and common events to Android in the Zoom bridge**

Exits and common events take separate routes to native code in the Android JS bridge pattern of the Zoom plugin (Anthropic's knowledge-work-plugins repository, virtual-agent skill). An exit reaches Android as a call to `AndroidExit.handleExit()` with nothing passed. A common event `e` is first serialized with `JSON.stringify`, and the resulting JSON string goes to `AndroidCommon.handleCommon`.

```javascript
exitHandler: { handle: function() { AndroidExit.handleExit(); } },
commonHandler: { handle: function(e) { AndroidCommon.handleCommon(JSON.stringify(e)); } }
```

Both calls are wrapped in a function named `handle`, one under `exitHandler` and one under `commonHandler`. These two handlers are the contents of the object assigned to `window.zoomCampaignSdk.native`.